After years of using Claude Code in a terminal, Dmitri, a database engineer, started running tasks from a browser on a borrowed laptop. Out of habit he reached for `/resume` and wondered which of his slash commands carried over.

Dmitri was working in a cloud session, a Claude Code session that runs on cloud infrastructure instead of his own machine. The rule for built-in commands there depends on what the command produces. Commands whose output is text are supported in cloud sessions. Commands that only run in the terminal interface are not available, and `/resume` is one of those.

A third group falls in between: commands that open a picker or panel in the terminal behave differently in a cloud session. To get back to earlier work, Dmitri can look in the sidebar at claude.ai/code, where his sessions appear.